Most US federal agency documents pass through one place, according to the Regulatory Source Catalog for the reg-feed-watcher skill in Anthropic's regulatory-legal plugin, and so the catalog recommends starting there. That feed supplies an abstract, a citation, an effective date and a comment deadline, and it spans every federal rule, proposed rule, notice and presidential document. No key is required and the response is JSON. The feed in question is the Federal Register API, listed as of May 2026 at `https://www.federalregister.gov/api/v1/documents.json`.